An operations analyst has access to several Claude tools and cannot decide which one suits a job that means gathering documents from many places and combining them into a summary. One executive user has given her own rule of thumb. Bethany Miles, Chief AI Officer at Advantage Solutions, a retail solutions provider for consumer packaged goods brands, said: "For anything that's pulling files, synthesizing, or creating workflows, that's where I use Claude Cowork." Claude Cowork gives Claude access to local files and lets it complete tasks autonomously, with agentic capabilities aimed at non-technical knowledge work. Miles's three categories cover the analyst's task of collecting and synthesizing material. Advantage's training followed a similar division: its 101 orientation covered chat, its 201 module covered Claude Cowork for multi-source workflows, and its 301 module covered Claude Code.